**Security review for a Zoom Phone integration: what should I verify?**

Three controls are listed in step 6 of the Zoom Phone preflight runbook, which belongs to the partner-built Zoom plugin in Anthropic's knowledge-work-plugins repository. For Smart Embed, the Zoom Phone surface loaded through an iframe or script, `postMessage` handling must enforce a trusted origin. For webhooks, signatures must be validated with the secret token. For OAuth, secrets must stay server-side only. One related caution appears in the runbook's decision tree: bad origin filtering is a suspected cause when the Smart Embed iframe is visible but delivers no events, so the origin check has to be correct as well as present.